**The `TRACEPARENT` variable for local commands**

`TRACEPARENT` is an environment variable holding W3C trace context. When beta tracing is active, Claude Code sets it for local commands, including Bash, PowerShell, hook and status line commands, so they can add spans to its trace. By default this happens only when `ANTHROPIC_BASE_URL` is unset or points at the Anthropic API. For a Bash or PowerShell command that Claude runs, the value is the context of the `claude_code.tool.execution` span.